**Q: I've built plenty of job APIs, and the server always issues the job ID. Why did the MCP tasks proposal go the other way?**

The reason was uncertainty after a failure. SEP-1686, the Model Context Protocol tasks proposal created 2025-10-20, looked at what happens with server-generated task IDs when a request times out or the connection fails. The client never receives the ID, so it cannot tell whether the server created the task. It also has no safe way to retry, because a second request could create a duplicate task.

Letting the client pick the ID removes that problem, since the server recognizes a repeated ID and returns an error. SEP-1686 is preserved as a historical record of the experimental tasks feature in the `2025-11-25` specification, and later protocol changes are not reflected in it.